**When do I have to strip thinking blocks myself, and which ones go?**

Manual removal is the remedy for a preserved-thinking 400 on the Claude API in three cases: you can't send the beta `prefix_mismatch_behavior` setting, thinking is off, or you removed a secret, personal data or injected text from the history. In that last case `"drop_block"` falls short because it leaves the thinking in your stored history.

Strip the block that the error names, plus every `thinking` and `redacted_thinking` block after it, and keep leaving them out of later requests. The rule widens if the history contains `role: "system"` messages or two consecutive messages with the same role: remove every `thinking` and `redacted_thinking` block in the conversation.